Before touching anything, the Owner at a bakery chain wants to be sure she follows the right procedure. A token for the Claude Enterprise MCP tunnel behind the ingredient-ordering assistant was exposed, and the machine it was stored on may have been accessed too.

Two checks settle the choice, and their order matters:

1. Look at the tunnel's page. A **Beta** badge, a **Beta token**, or a missing **Connect tokens** section sends her to the response for a research preview tunnel as the starting point.
2. Ask what else could be exposed. If both a setup token and a connect token could be out, or anything further such as stored keys, a host, or an Owner's account, she checks when to respond to a compromise.

Her page shows no beta marking and lists connect tokens, so the first case doesn't apply. The possibly accessed host triggers the second.